Kenji is writing a nightly script that should ask Claude to summarize the day's failed jobs and save the answer to a file. He tried having the script open a `claude-cli://` URL. A terminal window popped up with his prompt waiting in it, and the script received no output.

That is how a Claude Code deep link behaves. A deep link is a `claude-cli://` URL that opens Claude Code in a new terminal window and pre-fills the prompt, which isn't sent until a person presses Enter. It suits someone who wants to read, edit, and send a prompt, such as an engineer following a runbook.

Kenji's job calls for Claude Code's non-interactive mode, which runs Claude from a script and lets the script capture the output without opening a terminal. A script can still open a deep link when the aim is to hand a person a prepared session.